A tutoring service written in Go wants its everyday Claude model to be able to consult another model on hard math questions. The developer knows such a tool exists but not which client method and request type accept it.

The feature is the Claude API's advisor tool, a server-side tool in beta. In the Go SDK it goes through the beta namespace: `client.Beta.Messages.New` with `anthropic.BetaMessageNewParams`, and with the advisor beta constant listed in `Betas`.

```go
response, err := client.Beta.Messages.New(ctx, anthropic.BetaMessageNewParams{
    Model:     "claude-sonnet-5-6",
    MaxTokens: 4096,
    Tools: []anthropic.BetaToolUnionParam{
        {OfAdvisorTool20260301: &anthropic.BetaAdvisorTool20260301Param{
            Model: "claude-opus-5-6",
        }},
    },
    Messages: []anthropic.BetaMessageParam{
        anthropic.NewBetaUserMessage(anthropic.NewBetaTextBlock("Check this proof")),
    },
    Betas: []anthropic.AnthropicBeta{anthropic.AnthropicBetaAdvisorTool2026_03_01},
})
```

The top-level model is the executor and the tool's model is the advisor. The advisor has to be >= the executor, and invalid pairs get a 400.